**Q: The Bluetooth link between Claude desktop and maker hardware is developer mode only and not officially supported, correct?**

Correct on both points. According to Anthropic's claude-desktop-buddy repository, the Bluetooth Low Energy (BLE) API that connects Claude for macOS and Windows to maker devices is only available when the desktop apps are in developer mode. You turn that on through **Help → Troubleshooting → Enable Developer Mode**. Anthropic says the API is "intended for makers and developers and isn't an officially supported product feature." It is a lightweight, opt-in API that connects Claude Cowork and Claude Code to hardware that displays permission prompts, recent messages and other interactions, such as the repository's example ESP32 desk pet.